Nadia leads infrastructure at a language-learning company. Before a marketing campaign she wants to review the usage caps on one workspace in her Anthropic organization and adjust one of them from a script.

Workspace rate limits are available in the Anthropic TypeScript SDK under `client.organization.workspaces.rateLimits`. `list(workspaceID, { ...params })` sends GET /v1/organizations/workspaces/{workspace_id}/rate_limits and returns `WorkspaceRateLimitsPageCursor`. `update(rateLimitID, { ...params })` changes a single limit by sending POST /v1/organizations/workspaces/{workspace_id}/rate_limits/{rate_limit_id}, and it returns `WorkspaceRateLimit`. The two calls start with different IDs: `list` takes the workspace ID first, while `update` takes the rate limit ID first, even though its path contains both.

```ts
const limits = client.organization.workspaces.rateLimits;

// WorkspaceRateLimitsPageCursor
const page = await limits.list(workspaceID, { ...listParams });

// WorkspaceRateLimit, rate limit ID first
const changed = await limits.update(rateLimitID, { ...params });
```